Mei builds a code-search server on the Model Context Protocol (MCP). It needs to know which project folder to look in, and her first sketch has the server obtain that list from the client through `roots/list`.

That design depends on Roots, a feature that MCP specification revision 2026-07-28 deprecated (SEP-2577). Roots remains fully functional during the deprecation window, but new implementations should not add support for it.

The revision suggested three replacements for telling a server about directories or files. Mei can pass them as tool parameters, so that each search call names the folder it covers. She can identify them through resource URIs. Or she can set them in server configuration, which suits a server that always works on the same project. Because her users switch repositories often, she adds a folder parameter to her search tool.